A solo practitioner has watched a dozen AI demos and still can't decide what to try first. Mark Pike, Associate General Counsel at Anthropic, would reverse the order of her search. His advice to lawyers adopting AI, given in Anthropic's December 2025 article about its legal team's use of Claude, is to start with pain points, not technology. "Don't start with 'what can AI do?'" he advises. "Start with 'what do we wish we didn't have to do?'" In practice that means asking three questions about her own week: what is the busiest work, what drains energy, and what feels repetitive. Anthropic's legal team began the same way, listing its pain points on a whiteboard before building workflows.